`config` is the object that describes an environment in Claude Managed Agents (beta `managed-agents-2026-04-01`). It sits beside `name` in the body of `POST /v1/environments`. For a cloud environment, `config.type` is `"cloud"`, and the nested `config.networking` object spells out the network access that the environment has.

```json
{
  "name": "my-dev-env",
  "config": {
    "type": "cloud",
    "networking": { "type": "limited", "allow_package_managers": true, "allow_mcp_servers": true }
  }
}
```